**`listen.host`, `listen.port`, `tls.cert` and `tls.key`**

In the Claude apps gateway's `gateway.yaml`, the `listen` block controls where the gateway serves. `host` is the bind address and defaults to `0.0.0.0`. `port` is the bind port and defaults to `8080`. The optional `tls.cert` and `tls.key` are PEM paths, used if the gateway terminates TLS itself. A non-loopback `host` also makes `public_url` required.

```yaml
listen:
  host: 0.0.0.0
  port: 8080
  public_url: https://gateway.example.com
```